Collecting Medicaid policy-PDF links state by state is organized as a self-paced loop in the fraud-detection skill of Anthropic's healthcare plugin. Only one state is handled per iteration, or tick: its provider-policy index is found, the PDF links are scraped in Chrome, a `<state>.json` config is written, and the matching checklist row is flipped. The loop is invoked from `/loop`, and its instructions live in `plugins/healthcare/skills/fraud-detection/state-policy/CRAWL.md` in the anthropics/healthcare repository on GitHub.